By default the Claude API's Get Connector Usage endpoint returns 100 results per page to a Claude Enterprise caller whose key has the `read:analytics` scope. Any page size between 1 and 1000 can be requested through `limit`. To fetch further results, the caller copies the opaque cursor from the `next_page` field of the previous response and passes it as the `page` parameter.

```
GET /v1/organizations/analytics/connectors?date=2026-06-10&limit=1000
```